**Deterministic automation or AI tool workflows on Zoom**

An enterprise AI system that pairs a stable API core with an AI tool layer needs two skills from the partner-built Zoom plugin: `zoom-rest-api` plus `zoom-mcp`. Taken separately, work that must be deterministic and explicitly controlled per request, such as automation, configuration and reporting, points to `zoom-rest-api`. AI Companion or agent tool workflows over Zoom data point to `zoom-mcp`, and their Whiteboard counterpart over Zoom Whiteboard MCP points to `zoom-mcp/whiteboard`. The `zoom-general` skill in Anthropic's knowledge-work-plugins repository records these routes.